**Naming sessions after support tickets**

A support-tools developer named Omar starts one agent session per ticket. Every session receives an automatically written name, and he renames each one afterward to match the ticket number.

The Claude Agent SDK for TypeScript lets him skip that step. Version 0.2.113 added a `title` option to `query()`, which sets the session title and skips auto-generation:

```ts
title: "Ticket 4821: refund status"
```

An earlier release had dealt with automatic titles from another direction. Version 0.2.110 made auto session-title generation respect two environment variables, `CLAUDE_CODE_DISABLE_NONESSENTIAL_TRAFFIC` and `CLAUDE_CODE_DISABLE_TERMINAL_TITLE`. Those variables act at the level of the environment, while `title` is passed with an individual `query()` call. Because Omar knows the right name when each session starts, the `title` option matches his need.